A new operations coordinator at a logistics firm keeps switching between her chat with Claude and the company's internal knowledge base, copying procedures from one window to the other. She wonders whether Claude could look things up in that knowledge directly.

If her company keeps its knowledge in Guru, there is a listing for this in the Claude marketplace, at claude.com/marketplace/plugins/guru. The entry is named Guru, and its one-line description reads "Search and interact with your company knowledge." That description covers both halves of what she wants: finding information and working with it.

To set it up, she opens the marketplace page and chooses "Add to Claude," a link that opens in a new tab.